On November 2, 2026, developers building long-running agents on the Claude Platform gained a way to stop resending an entire conversation on each turn. Anthropic announced that day that a new Messages API feature for this purpose was available in public beta. The feature is called message threads, and its release stage at the announcement was public beta.